`file` and `github_repository` resources on a Claude Managed Agents (beta) deployment need a cloud environment. A deployment that targets a self-hosted environment has a different option: it can attach `memory_store` resources, on the condition that it uses an SDK worker. The Console's deployment form offers no memory stores for self-hosted environments, so they have to be attached through the API or SDK.